The rejected combinations for `max_tokens: 0` determine whether a prompt cache keep-alive, an idle-time request that refreshes an entry, can be sent. On Claude Fable 5.2, Claude Fable 5.1 and the Mythos counterparts, three can actually arise: `stream: true`, structured outputs (`output_config.format`), and Message Batches. Forced `tool_choice` and `thinking.type: "enabled"` already return 400 errors on these models in any request, so they never surface as keep-alive conflicts.